Web Search and Web Fetch are available to Claude inside a project chat in Claude Desktop on third-party (3P) version 20.10192.0 or later. The project chat is the conversation in which Claude starts a thread for each piece of a project's work. The two tools follow the same settings there as they do in a task. On versions older than 20.10192.0, Claude uses them only in the project's threads and not in the project chat itself.